**Our Claude assistant queries a live database. I figured I'd write the test cases first and sort out the data later. Fine?**

Reverse that order. A dependency on live external state should be noted at the very start of eval design, when you're first examining the flow. Databases count, as do search indexes and a customer's private documents.

To be reproducible, the eval needs fixtures (fixed test data) or a test instance of that database. Whether either one exists shapes everything you design afterwards, so find out before you write cases. If the flow can't be run reproducibly because the live state has since changed, the fallback is to stub the affected tools and grade the model's tool calls and response text.